**Q: Quick check before I add the Energy Aspects plugin to Claude: the company behind it is a research shop, right?**

Yes. The Claude marketplace listing for the plugin describes Energy Aspects as an independent research firm, and it says the firm is "trusted by traders, investors, and energy professionals worldwide." That characterization is the listing's own claim about the company. Traders, investors, and energy professionals are the three groups it names as the people who trust the firm. The plugin carries the firm's name and gives AI agents access to its energy market research and data across oil, gas, power, and related markets.